# How to apply for Tier 2 as an MCP SDK maintainer

SEP-1730, a Model Context Protocol (MCP) proposal created on 2025-10-29, classifies SDKs into three tiers and sets out how an SDK moves up. These steps follow the proposal as accepted, for an SDK seeking Tier 2; the current MCP specification and changelog are authoritative for anything that changed afterward.

1. **Assess the SDK yourself.** Compare it with the Tier 2 criteria:
   - 80% of conformance tests pass.
   - New protocol features are implemented within six months.
   - Issues are actively tracked and managed.
   - At least one stable release exists.
   - Basic documentation covers the core features. Comprehensive documentation with examples for all features is a Tier 1 requirement.
   - A dependency update policy is published, which Tier 1 requires as well.
   - A roadmap is published, as described below.
2. **Apply.** Submit a tier advancement request and include evidence.
3. **Wait for review.** The community review period lasts two weeks.
4. **Go through validation.** This uses automated conformance testing and GitHub statistics on issues.
5. **Receive the decision.** The MCP maintainers assign the tier.

## Which roadmap to publish

Tier 2 is named "commitment to be fully supported", and the roadmap is where that commitment appears. An SDK heading for Tier 1 publishes a roadmap showing its intent to get there. An SDK that will stay in Tier 2 indefinitely still has to publish one: a transparent roadmap that describes the SDK's direction and gives the reasons it is not feature complete.